Tobias is writing a small Model Context Protocol (MCP) server by hand for his translation agency. A client has asked which ready-made text templates the server offers, and he is unsure how to wrap his reply.

That request is `prompts/list`, and in MCP specification version 2026-07-28 a successful answer to it is a `ListPromptsResultResponse`. The envelope carries three fields:

```ts
interface ListPromptsResultResponse {
  jsonrpc: "2.0";
  id: RequestId;
  result: ListPromptsResult;
}
```

Tobias sets `jsonrpc` to the string `"2.0"` and fills `id` with a `RequestId`. The actual content goes into `result`, which must be a `ListPromptsResult`, the object that holds the list of prompts. His templates therefore belong inside `result`, not at the top level of the message next to `jsonrpc` and `id`.